An independent consultant doing due diligence on an acquisition target has his own notes and reports that he wants to use in his research with Claude. He asks which tools deal with putting files in, seeing what is there and getting one back, and where to turn for guidance.

Bigdata.com, a Claude marketplace listing that lets users search private documents alongside its public corpus, includes three document tools: `bigdata_upload_document`, `bigdata_list_documents` and `bigdata_fetch_document`. Their verbs, upload, list and fetch, line up with his three questions. The Bigdata.com listing also includes two more tools whose names begin with `bigdata_list_`, which are `bigdata_list_tags` and `bigdata_list_connectors`. Two further tools are named for help and instructions: `bigdata_help` and `bigdata_mcp_instructions`.